A front-end designer for an airline's trip-planning assistant spots a long internal code printed in a reply to a customer. On another screen, a search that found nothing left a blank panel. The answers were otherwise correct, and the existing tests passed.

What the user sees needs its own tests. Anthropic's guide to the anatomy of effective commerce agents (September 2026) lists interface evaluations among the five types of eval cases for a commerce agent, which it defines as an agent that simplifies buying and selling across an online catalog. These evaluations ensure three things: the right component is rendered, item caps are respected, and there are no internal identifiers in user-facing text. The guide adds that teams should test for timeouts and empty results too.

Her two sightings map to a case for internal identifiers and a case for empty results.